**Worked example: replacing a connect token on a Claude Enterprise MCP tunnel with two installs**

A company runs one MCP tunnel with two Helm installs of the tunnel stack, A and B. Each uses a different connect token. Token A expires in 20 days and token B in 60.

**Finding the dates.** Priya, an Owner, opens **Organization settings > Tunnels** at https://claude.ai/admin-settings/tunnels and selects the tunnel; a Primary Owner could do the same. Connect token expiry dates appear on this page whatever certificate option an install uses, and each token has to be replaced before its date.

**Why no warning is showing.** The page warns 30 days before the *last valid* connect token or certificate authority (CA) expires. Token B lasts another 60 days, so the page stays silent about token A. Priya caught the date through her own reminder. The warning has two other blind spots: it ignores the server certificate entirely, and it is too late for a CA under the "Your own CA" option.

**Ordering the work.** Since a tunnel can hold more than one connect token (and more than one CA), the old token and its replacement can exist side by side. The team proceeds in this order:

1. The operators check whether install A must run at the tunnel client limit. On Helm, that situation calls for a changed rollout strategy.
2. They deploy the new connect token to install A while the old one is still valid.
3. Priya opens the old token's three-dot menu and chooses **Revoke**.

Priya then adds a reminder for the new token's date and keeps the existing one for token B.